**`subscribedUsers_` and `SubscribeToUser` in the Zoom plugin's Windows Video SDK skill**

`subscribedUsers_` is the map that the Zoom plugin's `video-sdk/windows` skill uses to track video subscriptions in the Zoom Video SDK for Windows, and the skill recommends such a map for lifecycle management. It links each user to that user's video canvas. The `SubscribeToUser` helper returns early when the user is null or already in the map, and it records the user only when the subscribe call returns `ZoomVideoSDKErrors_Success`.

```cpp
std::map<IZoomVideoSDKUser*, IZoomVideoSDKCanvas*> subscribedUsers_;

void SubscribeToUser(IZoomVideoSDKUser* user) {
    if (!user || subscribedUsers_.find(user) != subscribedUsers_.end())
        return;

    IZoomVideoSDKCanvas* canvas = user->GetVideoCanvas();
    if (canvas) {
        ZoomVideoSDKErrors ret = canvas->subscribeWithView(
            videoWindow_,
            ZoomVideoSDKVideoAspect_PanAndScan,
            ZoomVideoSDKResolution_Auto
        );
        if (ret == ZoomVideoSDKErrors_Success) {
            subscribedUsers_[user] = canvas;
        }
    }
}
```